**The `transfer_labels` function**

`transfer_labels` is the complete pipeline in the scvi-tools label transfer reference, part of the bio-research plugin in Anthropic's knowledge-work-plugins repository. It transfers cell type labels from annotated reference data (`adata_ref`) to unannotated query data (`adata_query`). Its defaults are shown in the signature. The function returns three objects: the annotated query AnnData, the reference scANVI model and the query scANVI model.

```python
def transfer_labels(
    adata_ref,
    adata_query,
    cell_type_key="cell_type",
    batch_key=None,
    n_top_genes=3000,
    confidence_threshold=0.5
):
```

Its last line is `return adata_query, scanvi_ref, scanvi_query`.